Late on a Friday, the sole ops person at a grant-writing app for nonprofits wants to connect a new Google Cloud project to the company's Anthropic organization, figuring a mistake can be reversed on Monday.

For a platform offering Enterprise Frontier Safeguards (EFS) on Claude models on Google Cloud (Google managed), a beta that Google Cloud calls Preview, that assumption is wrong: you can't unlink a project yourself. Check which organization is signed in on the Verification Portal (portal.anthropic.com) before clicking anything. Then, for each project you'll use:

1. Open **Linked accounts** and click **Link account**.
2. Choose **Google Cloud** and type the project ID.
3. Run the gcloud commands that the portal displays, then click **I've granted access**.
4. Pick **Customer use** and click **Verify**.